**I've been wiring up browser use for my app and want an image of what's on screen. Which tool is that, and what exactly does it grab?**

That is the `screenshot` tool in the browser toolset of the Claude Messages API. It captures the current browser viewport. Its input type is `BrowserScreenshotInput`, which has one optional field, `tab_id`, and the capture is taken from the active tab when that field is omitted.

The viewport is also the frame used for coordinate targets in browser actions. Their `x` and `y` values are viewport pixels, counted from the left and top edges, in the same frame as a full-viewport screenshot.